Sending `user.message` to a Claude Managed Agents session that has reached its session budget returns a 400, as does anything else that would begin new work. The error lists what is still allowed: `user.tool_confirmation`, `user.tool_result`, `user.custom_tool_result` and `user.interrupt`. Getting the session moving again takes a budget change or removal, since none of those four can resume it. Because they wrap up work in progress, the four are called settle events.